Ten minutes must pass after the first new object shows up under `slab/` or `safeguards-data/slab/` in your bucket before an Enterprise Frontier Safeguards (beta) workspace on Claude Platform on AWS receives anything besides non-sensitive test requests. The wait exists because data might reach Anthropic-managed storage while the bucket selection has yet to take effect, even for new workspaces or under a Legacy Zero Data Retention (ZDR) arrangement. The data concerned is Sealed Safety Data: prompts, responses, and model reasoning encrypted in Anthropic's format.